**AWS setup for Claude Desktop on 3P: the role it needs**

The AWS setup for Claude Desktop on 3P with Amazon Bedrock is a one-time procedure, performed whichever authentication approach the organization chose. The administrator doing it needs an AWS role with three capabilities: it can use Amazon Bedrock, it can manage IAM Identity Center, and it has the AWS Marketplace permissions that AWS lists in its model access documentation.